`guideline-generation` is the skill that orchestrates generation in Tribe AI's Brand Voice plugin for Claude Cowork. Besides its `SKILL.md`, it carries two reference files. One is `confidence-scoring.md`, which describes the scoring methodology. The other is `guideline-template.md`, which contains the full output template.

```
└── guideline-generation/
    ├── SKILL.md                     # Generation orchestration
    └── references/
        ├── confidence-scoring.md    # Scoring methodology
        └── guideline-template.md    # Full output template
```